For one print on demand item, such as a poster, mug or T-shirt in Printify, Claude can draft the Etsy title, the description and 13 tags. Saving to Printify comes after the seller's approval of that text. In the Print on Demand Listings for Etsy plugin, this one-product task is handled by the skill called `write-pod-listing`.